**Before and after: tightening the output of a Claude gift selector**

A toy retailer wants its gift selector, built on the Claude API, to be non-promptable. That status depends on the product itself restricting what end customers can send, what they can see, or both. A system prompt supports those restrictions but can't replace them. The team chose to restrict what shoppers see by using structured outputs, which have Claude return values that fit a schema.

The first draft produced replies like this:

```json
{"product_id": "TOY-2291", "message": "Any text Claude writes appears here"}
```

The `product_id` value is a real limit, because the retailer's code looks it up and shows its own name, photo and description. The `message` value isn't. An open text field lets free text reach the shopper even though it sits inside a schema. The revised reply drops it:

```json
{"product_id": "TOY-2291"}
```

Three checks followed the change.

1. **Citations.** Someone suggested restoring the message and backing it with citations. Citations and structured outputs can't be used together in one request, so that request can't carry both.
2. **Customer-managed key.** A builder who uses one needs to confirm what it turns off or changes. With some models, structured outputs are on that list, which would affect the guardrail this design relies on.
3. **Other routes to Claude.** The lookup ran only in the website's front end, while the retailer's own API returned Claude's raw reply. A route that skips the limit can leave the offering promptable, so the lookup moved to the server, where both routes pass through it.